**My Claude Code mod's command does nothing until Claude finishes. Can it run sooner?**

*So I've got a slash command that opens a pane with `$.ui.open`. It works fine when Claude is idle, but if I type it mid-task it just sits there until Claude is done. I want to peek at the pane during the work!*

That delay is the default: a command typed during a turn waits for the turn to end. To let it open the pane while Claude is still working, add `immediate: true` when your mod registers the command:

```javascript
await $.command.register({
  name: 'hello-tabs',
  description: 'Open the hello-tabs pane',
  immediate: true
})
```

The flag belongs on the command registration. It isn't one of the fields of `$.ui.open`, so the call that opens the pane stays unchanged.